A freelance programmer building a Mac app for a music teacher's remote lessons has all the pieces of a video call sketched on paper: camera, microphone, credentials, setup, joining. He is unsure which comes first.

The macOS Session Join Pattern in the Zoom plugin for Claude gives an order for the Zoom Video SDK: fetch a video token, initialize the SDK, set the delegate, join the session, then start video and audio.

```swift
func joinSession(sessionName: String, userName: String) async throws {
  let token = try await tokenService.fetchVideoToken(sessionName: sessionName, userName: userName)

  try videoSDK.initialize(with: initParams)
  videoSDK.delegate = self

  try videoSDK.joinSession(
    sessionName: sessionName,
    userName: userName,
    token: token
  )

  try videoSDK.videoHelper.startVideo()
  try videoSDK.audioHelper.startAudio()
}
```

The token comes before the join because the join call takes it as an argument. In this pattern the camera and microphone on his sketch belong at the end, after the join call.